One thrown tool error, or one failed `client.beta.sessions.events.send` call, is enough to halt the basic streaming loop that a TypeScript client can use for custom tools in Claude Managed Agents (beta). A client that should survive those failures, and that should work on several tool calls at the same time, can start from the reference custom tool loop. Its send helper waits 10 seconds and tries again after a retryable failure. It doesn't retry everything: a 401 or 403 is thrown, and a refusal that no retry can change is dropped.